A junior privacy analyst can approve routine matters but isn't always sure when to take something upstairs. His manager wants their assistant to know where that line sits.

The privacy-legal plugin from Anthropic's claude-for-legal repository learns this in its cold-start interview. It asks how many privacy people the team has and whether there is a DPO (data protection officer), in-house or outside. It then asks who receives escalations, such as a DPA (data processing agreement) position above the user's approval threshold, a DSAR (data subject access request) with legal exemptions in play, a novel processing activity that doesn't fit the PIA (privacy impact assessment) template, or a regulator inquiry.

The user names a person or role (the GC, the CPO, their boss) or says "I decide myself." That answer is how the plugin knows when to say "you can handle this" versus "loop in" someone.